**Questions from a drug safety analyst about ToolUniverse in Claude**

*Is this integration meant for agencies like mine?*
Yes. Government and regulatory agencies are an intended audience of ToolUniverse, which reaches Claude as a desktop extension in the Claude Desktop App. For them it targets better regulatory decision-making, improved analysis of adverse events, faster drug approval processes and comprehensive safety monitoring.

*Can I study approved drugs with it?*
ToolUniverse has OpenFDA tools and ADMET-AI, a set of drug property prediction models. One sample request asks Claude to analyze the molecular properties of FDA-approved hypertension drugs, predict their ADMET (absorption, distribution, metabolism, excretion, toxicity) profiles and identify potential side effect patterns. The workflow queries FDA drug databases for approved medications, calculates molecular descriptors, predicts pharmacokinetic profiles, analyzes structure-activity relationships and identifies potential repurposing opportunities.

*What about published evidence?*
Literature workflows run searches across PubMed, Europe PMC and bioRxiv, then summarize papers and pull out key findings. Semantic Scholar supports citation network analysis, temporal analysis reveals trends, and results can be cross-referenced with ClinicalTrials.gov. You can specify the output, for instance a structured, cited table comparing recent CRISPR off-target detection methods.

*Who is responsible for the data?*
The databases are third-party resources owned by their original sources. ToolUniverse bears no responsibility for their accuracy, completeness or continued availability.

*Where can I explore and get help?*
The AIScientist.Tools web platform lets you discover and run tools live among 700+ scientific tools. Installation, usage and advanced features are covered in the ToolUniverse Documentation, including a 5-minute quick start. Use the Slack Community for peer support and GitHub Issues for bugs or feature requests.